**Q: I've made a memory store on Amazon Bedrock with Claude Managed Agents. How do I put a memory in it, and how do I see what's already there?**

Both operations use the store's `memories` path in the beta Amazon Bedrock Memory Stores API. Send a POST to create a memory in the store, and send a GET to the same path to list the memories that the store holds:

```
POST /anthropic/v1/memory_stores/{memory_store_id}/memories
GET  /anthropic/v1/memory_stores/{memory_store_id}/memories
```

Replace `{memory_store_id}` with the identifier of your store. Memories are always addressed through the store that contains them, so each create or list request applies to the one store named in its path.